**Blocking every Claude account from Claude Duet for Mac**

Shutting all Claude accounts out of Claude Duet for Mac takes two enforced keys in the configuration profile, one from each group:

1. `inferenceProvider` or `bootstrapUrl`
2. `deploymentMode` set to `3p`, or `disableDeploymentModeChooser` set to `true`

If accounts can still sign in, an admin on Team, or on Enterprise in the private beta, has three things to check. A `deploymentMode` of `1p` removes the block. A `bootstrapEnabled` value of `false` means `bootstrapUrl` is disregarded. The app may also not have been reopened, which is when sign-in limits begin.